**Q: Am I right that the element templates bundled with /claim-chart are only a starting point, and I still need my own jurisdiction's law?**

You are. The guardrails of the /claim-chart skill, in the litigation-legal plugin of Anthropic's claude-for-legal repository, state that elements (the components that must be proved for a claim or defense) are jurisdiction-specific. The skill's template library is described as a baseline only, and the controlling pattern jury instruction or statute controls. In civil mode, Claude is told to consult `references/element-templates.md` for the baseline list and to confirm the controlling pattern instruction or statute with the user before mapping any evidence. The origin of the elements is then stated on the chart's `_elements` sheet.